**Q: My MCP server is connected to Claude Code but gets no permission requests. What has to be true for relay to work?**

Being connected isn't enough. Claude Code v2.1.234 and later sends permission requests only to servers it registered as channels for the session, so relay sits behind the same session opt-in and organization controls as channel message delivery. Channels are in research preview, and Team and Enterprise organizations must explicitly enable them. You also need to opt the server in with `--channels` or the development flag, and the server must declare the permission capability. In TypeScript with `@modelcontextprotocol/sdk`, the `Server` constructor includes:

```ts
capabilities: {
  experimental: {
    'claude/channel': {},
    'claude/channel/permission': {},
  },
  tools: {},
},
```

Declare it only if your channel authenticates senders, because anyone who can reply through it can approve or deny tool use.